Marcus, a partner at a buyout fund, opens a workbook and cannot tell what the fourth tab contains, while the summary at the front runs on for three pages. He asks his team what a well-organized one would look like. The datapack-builder skill, found in the investment-banking plugin of Anthropic's financial-services GitHub repository, sets a standard for the Excel data packs that it builds for investment committee review.

The skill's final delivery checklist, which is completed before a data pack is delivered, opens with three structure items. All required tabs must be present and in logical sequence. Each tab must have a clear header and title. The executive summary must be concise, which the checklist defines as fitting on one page. The workbook Marcus received fails two of the three: the fourth tab needs a header and title, and the summary needs cutting to one page.